**Q: Setup for the privacy-legal plugin ends with a summary. Which part deserves the closest read?**

The DPA playbook, which records the positions your team takes in data processing agreements. In Anthropic's claude-for-legal privacy-legal plugin, the cold-start-interview skill tells Claude to show a summary after it writes the practice profile, the configuration file that the plugin's other skills read from. Claude is to single out the playbook and ask you to confirm that your positions were captured correctly. The skill gives this wording: "Here's what I heard. The DPA playbook is the part to check hardest — did I get your positions right?"